`quickEntryScreenshotsEnabled`, set to `false`, turns off a Windows feature that Claude Desktop v20.24353.0 (2027-01-05) added for third-party (3P) deployments. That release put the windows of other apps into the @ menu in the Claude tab. When a user picks one of those windows from the menu, Claude gets a picture of it.